Threshold compaction, the Claude Platform beta in which the API summarizes older context at a token threshold, is ideal in two situations. The first is a multi-turn chat product whose users are meant to stay in a single chat for a long time. The second is a task-oriented prompt that demands a lot of follow-up work, frequently tool use, and might exceed the context window as a result.